# Worked example: reading a Disable API Key response

An administrator disables a developer's key through the Claude API's Disable API Key endpoint and receives an `APIKey` object such as this one:

```json
{
  "id": "apikey_01BcDeFgHjKmNpQrStUvWxYz",
  "created_at": "2024-10-30T23:58:27.427722Z",
  "created_by": {
    "id": "user_01WxYzAbCdEfGhJkMnPqRsTu",
    "type": "user"
  },
  "expires_at": null,
  "key_type": "user",
  "name": "Developer Key",
  "partial_key_hint": "sk-ant-api03-R2D...igAA",
  "principal": {
    "type": "user_actor",
    "user_id": "user_01WxYzAbCdEfGhJkMnPqRsTu"
  },
  "scope": {
    "type": "workspace",
    "workspace_id": "wrkspc_01AbCdEfGhJkLmNpQrStUvWx"
  },
  "status": "inactive",
  "type": "api_key"
}
```

All eleven fields of the object are visible here, and `type` is always `"api_key"`.

**Is the key off?** Yes. `status` reads `"inactive"`, the value of a disabled key. The other possible values are `"active"`, `"archived"` and `"expired"`.

**Which key is it?** Besides `id` and `name`, there is `partial_key_hint`, a partially redacted hint for the key. That field can also be `null`.

**When was it made, and does it expire?** `created_at` is an RFC 3339 datetime string. `expires_at` uses the same format when the key has an expiry, and the `null` shown here means that it never expires.

**Who created it?** `created_by` holds the creator's `id` and a `type` of `"user"` or `"service_account"`. Legacy, workload-identity-federated and system-created keys have no recorded creator, and the field is then `null`.

**Whom does it act as?** That is the job of `principal`, a separate field from the creator. This key acts as a User, shown by `"user_actor"` and a `user_id`. A key acting as a Service Account would show `"service_account_actor"` and a `service_account_id`, and a key with no principal would show `null`.